**How much code changes when a Claude async-tools loop adds a beta feature**

Only two things need editing in Python or TypeScript: the request moves to `client.beta.messages.create`, and type annotations take their beta names, such as `BetaToolResultBlockParam` in Python. The added feature's beta header is sent as well. Logic for running results and for answering wait calls carries over, since these two SDKs define `status` and the wait tool in their beta types too.